**Seeing when Zoom SDK callbacks fire on Windows**

To find out when a Zoom Meeting SDK listener method is actually called, a developer can print a short message from its body. A statistics warning can be written out as an integer through `static_cast<int>(type)`, and an expired identity, delivered to `onZoomIdentityExpired()`, can be logged with a reminder to regenerate the JWT token. The partner-built Zoom plugin in `anthropics/knowledge-work-plugins` recommends this `std::cout` approach for debugging and names it the logging implementation.

```cpp
void MeetingServiceEventListener::onMeetingStatisticsWarningNotification(StatisticsWarningType type) {
    std::cout << "[MEETING] Statistics warning: " << static_cast<int>(type) << std::endl;
}
```